Seven tools support the work of finding and hiring Fiverr freelancers from a conversation with Claude. One is `find_freelancers`. Four have "seller" in the name: `get_seller_profile`, `get_seller_reviews_summary`, `list_seller_gigs` and `list_seller_reviews`. The remaining two, `take_brief_to_mira` and `talk_to_mira`, are named for Mira, Fiverr's AI headhunter. Together they make up the tool list of Fiverr's MCP in the Claude marketplace on claude.com.